**Unfetchable submodule commits and edits left on the runner**

A teammate finds that the parent repository references a submodule commit they can't fetch, or that edits made inside a submodule never left the runner's disk. Both outcomes are possible in Claude Code self-hosted environments, the Team and Enterprise public beta for running cloud sessions on your own machines, even with the commit-and-push reminder installed. That reminder is the reference Stop hook, `stop-hook-nudge.sh`. It stays silent about uncommitted files within a submodule and doesn't verify that commits made in a submodule have been pushed.